`@modelcontextprotocol/server` is the package that a v2 MCP server's `package.json` should depend on, in place of the v1 package `@modelcontextprotocol/sdk`. The mcp-builder skill's SDK v2 quality checklist pairs it with `zod` at `^4.2.0` or later and forbids imports from `@modelcontextprotocol/sdk/...` or `zod/v3`. The guide's own sample server imports look like this:

```typescript
import { McpServer } from "@modelcontextprotocol/server";
import { serveStdio } from "@modelcontextprotocol/server/stdio";
import * as z from "zod/v4";
```